No prior-art search, no assessment of what is in the art, and no claim construction take place in the invention screen offered by Anthropic's claude-for-legal repository. Every output is meant to open by saying that it is "a first-pass screen by a non-specialist, not a patentability opinion," and Claude is told neither to omit nor to weaken that line. These instructions belong to `invention-intake`, the ip-legal plugin's skill for triaging invention disclosures.